**Need a proper citation for WideSearch in my writeup on Claude costs. Also, it's a single-answer lookup quiz, right?**

The citation is Wong et al., "WideSearch: Benchmarking Agentic Broad Info-Seeking," arXiv:2508.07999, 2025.

It isn't a single-answer quiz. WideSearch sets broad web-research tasks whose output is a table with many rows, and the grade reflects two things: how complete the table is and how accurate it is. Anthropic uses the benchmark in "Optimizing for cost and intelligence", where it is one of four on which Claude Fable 5 was compared across effort levels. If you cite those Claude numbers too, attribute them separately, since they come from Anthropic-internal runs.